**Where AWS credentials go when listing thread events on Amazon Bedrock**

Three AWS credential values and a region are used in Anthropic's example curl call for reading a Claude Managed Agents thread's events on Amazon Bedrock through the beta List Session Thread Events endpoint. The access key ID and secret access key are joined by a colon in `--user "$AWS_ACCESS_KEY_ID:$AWS_SECRET_ACCESS_KEY"`. The session token travels in `-H "x-amz-security-token: $AWS_SESSION_TOKEN"`. The region appears in the host, `https://bedrock.$AWS_REGION.amazonaws.com`, and again in `--aws-sigv4 "aws:amz:$AWS_REGION:bedrock"`, the option that applies AWS SigV4 signing.